**Git Large File Storage (LFS) and marketplace plugins**

Git Large File Storage (LFS) files aren't fetched by Claude Desktop on 3P. When a marketplace repository stores one of a plugin's files in LFS, Claude Desktop installs a placeholder instead of the file, and the **Plugins** page can then show the warning "Some plugin files couldn’t load". The risk is greatest for hooks: a hook that needs the file stops working, and this can let Claude take actions that the hook is meant to block.